The engineering manager of a telehealth startup is planning next quarter's tooling. He would like automated feedback on every GitHub pull request and a service that keeps watch over the team's repositories.

Anthropic has a product for each: Claude Code Review reviews GitHub pull requests, and Claude Security is the managed service that monitors repositories. His company, however, runs a Claude Enterprise organization with the HIPAA configuration applied, the setting that brings local Claude Code and Cowork under its Business Associate Agreement (BAA) with Anthropic. While that configuration is applied, neither Claude Code Review nor Claude Security is available, and no setting turns them on.

He should leave both out of the plan. His developers whose seats include Claude Code can still run it locally in the terminal.